Priya, a platform engineer, connected an AWS role so Claude could read deployment buckets from the infrastructure channel, and it has worked for weeks. In a channel created this morning, the same request returns `injection failed`.

Her setup uses Claude Tag's federated agent access, in which Claude presents an identity token whose subject identifies the agent. A common cause of this symptom is a rule that lists exact subjects, which refuses each new agent until its subject is added. That rule can be a trust policy, attribute condition, IAM grant, VPC Service Controls rule, gateway, or authorization server.

For an AWS role, Google Cloud identity, or authorization server, Claude reports `injection failed`; from a gateway or a Google API, it can report a 401 or 403. Priya should check whether her trust policy names individual subjects. Any subject she adds must start with her organization's **Subject prefix**.